The suggest-patches recipe is run by the ci-review skill of the Claude Security plugin for Claude Code only if patches are permitted and a finding without `older_than_the_change` survived. The selection is normally `all`, and the patch base is the full commit id that the scan stamped (`revision.commit`). The recipe runs even in an unclean working tree. One exception applies at a `change_scan_effort` of `high`: `all` would then take older flaws too, so the skill selects the ids of findings without `older_than_the_change`, as in `F1,F3`.